Omar tests software for a webinar company. He ran a teammate's Windows capture bot, saw it log that recording had begun, and then searched the disk for a video file without finding one. He is about to file a bug.

The missing file is expected. In the Zoom Windows Meeting SDK, as the guide in the Zoom plugin for Claude explains, `StartRawRecording()` does not create a recording file on disk. It only enables raw data capture through SDK callbacks. The guide marks the call as critical, because with the raw recording method it must be made before any video data can be captured:

```cpp
SDKError err = recordingCtrl->StartRawRecording();
```

Here `recordingCtrl` is the meeting's `IMeetingRecordingController`. The call needs host/co-host permissions or special SDK app privileges. If Omar ever sees `SDKERR_WRONG_USAGE`, the bot may lack those permissions.